**The MCP server's role inside a Claude plugin**

Within a Claude plugin, the MCP (Model Context Protocol) server is the piece that reaches the developer's product. The developer builds and hosts the server, and the plugin's `.mcp.json` file points at it. Skills have a separate role: any skills included in the plugin teach Claude how to use the server. The server supplies access, `.mcp.json` says where the server is, and skills supply the know-how.